**I assumed compaction with preserved thinking was a Claude API exclusive. Our company buys Claude through a cloud provider, so are we locked out?**

That assumption is wrong. The feature, which lets thinking blocks in turns kept after an API-written summary stay valid, is in beta on the Claude API and also on Amazon Bedrock, Claude Platform on AWS, Claude Models on Google Cloud (Google managed), and Microsoft Foundry in both forms, hosted on Anthropic and hosted on Azure.

The catch is model coverage. Nine models are listed for the Claude API, Google Cloud (Google managed) and Foundry hosted on Anthropic. Claude Platform on AWS has seven, and Amazon Bedrock and Foundry hosted on Azure have four each, with different lineups.